The Valuation group in Task 4 of the initiating-coverage skill (equity-research plugin, Anthropic's financial-services repository) lists required charts that go beyond the mandatory chart_28, a DCF (discounted cash flow) sensitivity heatmap, and chart_32, the valuation football field. The additional charts are chart_29 DCF Valuation Waterfall, chart_30 Trading Comps Scatter Plot, chart_31 Peer Multiples Comparison, chart_33 Price Target Scenarios and chart_34 Historical Valuation Multiples.